**`engagement_started` in the Zoom Virtual Agent web example**

`engagement_started` is an event that the Zoom plugin's Virtual Agent Campaign-First example subscribes to through the `on` method of `window.zoomCampaignSdk`. The subscription sits inside the `zoomCampaignSdk:ready` handler and comes after the call to `show()`. In this example from anthropics/knowledge-work-plugins, the callback just logs a message.

```javascript
window.addEventListener('zoomCampaignSdk:ready', () => {
  window.zoomCampaignSdk.show();
  window.zoomCampaignSdk.on('engagement_started', () => {
    console.log('engagement started');
  });
});
```